# How to recover MCP event subscriptions after a server restart

These steps are for client developers using SEP-3415, the MCP Events Extension (created 2026-10-05, status Final). The SEP is a record of the accepted design, so confirm details against the current specification.

1. **Keep the subscription list in the client.** The client's list is canonical. Asking the server for everything it holds is not a substitute, because there is no server-side "list all subscriptions" short of enumerating per principal, the authenticated MCP identity.

2. **Treat each delivery mode by its scope.** A push stream (`events/stream`) ends with its connection. A poll (`events/poll`) covers one request. A webhook subscription (`events/subscribe`) is as durable as the TTL, or lifetime, that the server granted.

3. **Read the granted TTL.** Short TTLs are what a server grants when it wants soft, in-memory state: a crash never leaves the client orphaned, and a client that vanishes leaks nothing. Long or no-expiry TTLs mean the server has opted to persist the subscription for that lifetime.

4. **Authenticate, then resubscribe.** Resubscribing is how server state is rebuilt. Webhook mode demands an authenticated principal, which forms part of the identity `(principal, delivery.url, name, arguments)` and prevents other tenants from guessing it. Were authentication absent, anybody could cancel another tenant's subscription or rotate its secret.

5. **Branch on errors correctly.** Distinguish failures by code, by method or by the typed `data` discriminator. The extension uses five general-purpose codes plus the base `InvalidParams`, which covers static request errors. Names such as `EventNotFound`, `TooManySubscriptions` and `SubscriptionNotFound` belong to an earlier draft. The proposal left undecided whether to allocate new codes at all or fold them into `InvalidParams`.